Every night, a cron job at an agricultural forecasting service pulls Anthropic's file of qualifying companies again and overwrites yesterday's copy. Nobody records which edition a given farm cooperative was compared with.

That file is the eligibility list for Enterprise Frontier Safeguards (EFS) on Claude Platform, and it is versioned. A platform downloads each version once and stores the version's ID. The forecasting service should therefore fetch a version a single time and keep its ID, while making sure it holds the newest version for onboarding.

The download requests are the same ones used for zero data retention (ZDR), so any code the service wrote for ZDR eligibility carries over. Access has two conditions: the platform has been approved, and it has accepted the EFS terms.